**My cost sheet says Claude computer use adds about 735 tokens for the tool plus under 500 in the system prompt. Is that still right after we move to `computer_toolset_20260801`?**

No. Those numbers describe the two earlier, beta tool versions, `computer_20251124` and `computer_20250124`. For them, the overhead has two parts:

- 466–499 tokens are added to the system prompt.
- Each tool definition costs about 735 input tokens, a figure measured with `computer_20250124`.

Neither figure carries over to `computer_toolset_20260801`. Declaring that toolset with its default members adds about 4,500 input tokens to a request, covering both its member tool definitions and the tool use system prompt. Keep your current numbers for traffic on the earlier versions and add a separate line for the toolset.